Nadia built a travel-planning assistant. Claude sometimes asks the traveler to choose between two itineraries and, in that same reply, also lines up further actions such as writing a file. In her logs, some of those actions now come back marked as skipped.

Her app uses the Claude Agent SDK for TypeScript, where the question is asked through the `AskUserQuestion` tool. Release 0.3.345 changed how tool calls written after `AskUserQuestion` in the same reply are handled. Only read-only tools start before the question is answered. Once the answer arrives, any of those calls that have not started get a skipped result.

So a file write queued behind the question does not run ahead of the traveler's choice. Nadia's interface should treat these skipped results as expected behavior rather than as failures.